`--include-partial-messages` is a Claude Code CLI flag that includes partial streaming events in the output. It has two prerequisites on the same command line: `--print` (short form `-p`), which selects print mode, and `--output-format stream-json`. A complete invocation is:

```bash
claude -p --output-format stream-json --verbose --include-partial-messages "query"
```